**Exchange picker in tres-wallets-upload**

The tres-wallets-upload skill, part of the TRES Finance plugin for Claude Code, specifies how Claude presents the validated exchanges that it fetches live from Tres Finance. The exchanges are sorted A-Z by their `displayName` value and shown as a native `<select>` dropdown, either with `ask_user_input_v0` or inline in a `show_widget` form. The layout is meant to mirror the Tres UI, including a "Connection Guidelines ↗" link placed alongside the label.